`ZoomMtg.join()` is the join call of the Zoom Meeting SDK's full-page Client View. As shown in the Zoom plugin's `build-zoom-meeting-sdk-app` skill (anthropics/knowledge-work-plugins), it takes `sdkKey`, `signature`, `meetingNumber`, `userName` and `passWord`, plus `success` and `error` callbacks. The signature is to be generated server-side.

```javascript
ZoomMtg.join({
  sdkKey: 'YOUR_SDK_KEY',
  signature: 'YOUR_SIGNATURE',  // Generate server-side!
  meetingNumber: 'MEETING_NUMBER',
  userName: 'User Name',
  passWord: '',  // Note: camelCase with capital W
  success: function(res) { console.log('Joined'); },
  error: function(err) { console.error(err); }
});
```